Generic forms are what the /cd, /takedown, /oss, /portfolio and /clause skills would otherwise default to. To have them work from a practice's actual templates, enforcement triggers and portfolio data, the user hands over existing materials during setup, for example brand guidelines or the IP clauses of a standard agreement. That handover happens in "Practice documents," Part 3 of the cold-start interview belonging to the ip-legal plugin in anthropics/claude-for-legal.